**My understanding is that an "autonomous" Claude Fable 5.1 agent treats every message as a work order. Correct?**

No. Anthropic's autonomy block, a system prompt addition for finishing long tasks, draws the line this way:

```text
For reversible actions that follow from the original request, proceed without asking. Stop only for destructive actions or genuine scope changes the user must decide.
```

It also carries an exception for messages that don't request a change. When the user is describing a problem, asking a question, or thinking out loud, the deliverable is the model's assessment. Claude Fable 5.1 is told to report its findings and stop, and to apply no fix until the user asks for one. "Why does this test keep failing?" calls for a diagnosis, while "fix this test" calls for the edit.